**Effort and the shape of tool use**

A Claude request that includes tools produces two kinds of output: the tool calls, and the text that explains them. The effort parameter, set in the Messages API as `output_config.effort`, governs both. Changing it therefore alters what an agent does as well as how much it says.

On the Claude models that support effort, such as Claude Opus 4.7, a lower level tends to compress the work. Several operations get folded into one call, the total number of calls drops, the model acts without a preamble, and its confirmation at the end is terse. A higher level might do the reverse: more calls, a plan stated before any action, a detailed summary of what changed, and fuller comments in the code it writes. These are tendencies, so an application should not depend on an exact call count.

Claude Opus 4.7 shows why the choice matters for exploratory work. Repeated tool calling, detailed web search and knowledge-base search are the tasks for which `xhigh` is the recommended start, at the price of meaningfully more tokens than `high`. The `high` level is often the best balance of quality and token efficiency, and `medium` suits an average workflow that should give good results at reduced cost.

The levels also bind more tightly on Claude Opus 4.7 than on Claude Opus 4.6, most of all at `low` and `medium`. At the lower levels, Claude Opus 4.7 keeps to what was asked and does not go beyond it. If its reasoning on a complex problem looks shallow, the better remedy is a higher effort level, not a prompt written to work around the setting.